Three of four calls succeed in a new access-review tool at a ferry-booking company, and the fourth is refused every time. All four use the same credential, which the company's primary owner created in claude.ai last week.

The refusal is `403 Forbidden`. For a call made with an Admin API key, that status can mean the key lacks a scope, a permission selected at creation, that the endpoint needs. The developer should read the error message, because it names the scopes the endpoint accepts.

Her credential is an Enterprise Admin API key, and no scope can be added to one after it exists. The repair is a replacement: create a new key with the full set of scopes, switch the tool over, check that its calls succeed, and delete the old key. Before asking for the new key, she lists every scope that all four calls need.